# Post-incident review: a setup script and its shared header block

**Background.** A team provisioned Claude Managed Agents (beta) with a shell script that sent raw HTTP requests. Raw requests to these endpoints need an API key, an `anthropic-version` header and an `anthropic-beta` header, and the script defined them once for all calls:

```
x-api-key: <key>
anthropic-version: 2026-10-21
anthropic-beta: managed-agents-2026-04-01
```

(`Authorization: Bearer <key>` would have served equally well for the key.) The script created agents and environments with this block.

**What happened.** An engineer added a step that created a memory store. Knowing that memory stores use `agent-memory-2026-07-22`, the engineer added that value to the shared block and left the existing one in place. The new step failed with a 400.

**Cause.** The two beta values cover different resources. `managed-agents-2026-04-01` applies to agents, environments, sessions, vaults, deployments and deployment runs. Memory stores take `agent-memory-2026-07-22` instead, and sending both on a memory store request returns a 400.

**Fix.** The beta header left the shared block and is now chosen per request. Memory store calls send only the memory value. The script's Files API and Skills API calls now send no beta header, since those APIs are out of beta and don't need one.

**Follow-up.** The team moved its agent and environment definitions out of the script and into version-controlled files synced with `ant apply`, the approach recommended for most users. The CLI drives the same underlying endpoints that the script had been calling directly, as do the SDKs.